A retired couple want to buy a small home in southern Europe and have not settled on a country. Before connecting a property service to Claude, they want to know which markets it covers and whether they would see more than a price and an address.

The idealista listing in the Claude marketplace addresses both points. According to that listing, connecting idealista with Claude gives access to the largest selection of property listings in Spain, Italy, Portugal and France, with France marked as beta. "Largest" is the listing's own claim. The listing says the access includes photos, property descriptions and idealista maps, combined with Claude's conversational capabilities. For the couple, four countries are named, and they should keep the beta label in mind if they search in France.